**Do I have to execute server tools myself like I do my own tools?**

*I've written the loop for my custom tools on the Claude API: read the `tool_use` block, run my function, post a `tool_result`. If I add a server tool such as web search, do I need a handler for that too?*

No. A server tool is one that Claude runs internally, and its results are folded straight into Claude's response without another round of input from you or your user. Client tools work the other way: your code executes them and must return the output in a `tool_result` block before Claude can continue. Keep your existing loop for your custom client tools, and don't write execution code for the server tool.